**Q: I turned on a few skills in my claude.ai settings. Do I have to copy them over somewhere before Claude Code can use them?**

No copying is needed. Claude Code loads the skills enabled for your claude.ai account automatically, with no setup, in Cowork sessions, in cloud sessions, and in terminal sessions where you sign in with that claude.ai account. These are called synced skills. They cover the skills you create or turn on in your claude.ai settings, the skills your organization provides there, and Anthropic's built-in skills such as `pdf` and `xlsx`. Terminal syncing requires Claude Code v2.1.273 or later, and some terminal sessions never sync, for example one that has only an API key or one that runs on Amazon Bedrock.